Continuing is a way to lower spend on a fallback credit retry. Under this Claude Platform beta, a refused request is retried on another model, the fallback model. When the refusal left a partial response and continuing is possible, the fallback model writes only the rest of the answer, and server tools that already finished aren't billed again. The partial response that you send back is billed as normal input.